For working with hubs in Box from Claude, there is one tool to list them, `list_hubs`, one to get a hub's details, `get_hub_details`, and one to get its items, `get_hub_items`. Two further tools, `who_am_i` and `list_tasks`, sit in the same tool list. All five come with the Box connector for Claude, where availability is under administrator control.